**My Managed Agents agent definitely fetched web pages, yet `web_fetch_requests` says 0 in the `session.usage` event. Bug?**

That zero is expected. In Claude Managed Agents (beta), the `session.usage` event reports server tool request counts under `server_tool_use`, and the two counters there behave differently. Web fetch requests have no per-request charge and aren't metered, so `web_fetch_requests` reads `0` even when fetches took place. Don't use it to determine whether your agent fetched anything.

Web searches are metered. The `web_search_requests` count is priced per request into the session's list cost, the running total at public list rates that a session budget is compared against. The rate is $10 USD per 1,000 searches.